An in-house counsel at a retailer has asked Claude how a regulation is being interpreted and applied. While the work runs, she wants to see the planned steps in a form she can scan, not packed into one paragraph.

The CoCounsel Legal plugin's `cocounsel-legal:deep-research` skill, which runs Westlaw Deep Research, sets the format for this. During the polling stage, when Claude checks on the research in progress, the skill tells it to render `research_plan`, the steps of the research, as a markdown unordered list. Each item takes its own line, and each line is prefixed with '- '. The stated purpose is that the steps display with clear visual separation. Claude is also told to insert a blank line before the list and another after it, so that the list renders cleanly.